**I heard the Code Modernization pane doesn't have a cut-over console or phone approvals. True? And why not?**

True on both counts, according to the README for the Code Modernization plugin's early-access live progress pane, in the GitHub repository anthropics/claude-plugins-official. It lists two features as not built. One is the cut-over console, described as a live diff of legacy-versus-modern traffic with automatic fallback. The other is approvals from a phone. The README gives one reason for both: they need an environment that the repository cannot test. It gives no date or plan for adding them.